"Get me ready for the Okafor meeting, everything they own and whether it's drifted," an advisor writes, having started a brief on the family's private funds. That request reaches beyond what the `/alts-brief` skill covers. The skill, part of Anthropic's Claude for Financial Advisors plugin, deals specifically with the alternative-investments sleeve, although it sets that sleeve beside the liquid book. When the advisor asks for the whole household picture, or the request merely reads that way, Claude is told to say in the brief that it covers alts only. The brief then points to `/portfolio-rebalance-review`, the skill for the full multi-asset drift review and rebalance prep. The advisor gets the alts brief with its limit stated and can run `/portfolio-rebalance-review` for the rest of the Okafor holdings.